**Q: My Claude agent runs in the background and nobody reads its replies live, so streaming is pointless for me, right?**

Not necessarily, because streaming on the Claude API can save real time in an agent loop. When a reply contains several tool calls, they arrive one after another, and each call finishes streaming before the reply as a whole does. A streaming loop can start each tool as soon as its call arrives instead of waiting for the entire reply. If a reply asks for three lookups, the first can already be running while the later calls are still arriving. Starting tools early is recommended when your replies carry several tool calls. In the Python SDK, you stream with `client.messages.stream()` in place of `create()`.